Claude Code versions before 2.1.337 drop more of a computer's managed settings when a developer signs in to an organization managed in the Enterprise Admin Console. In those versions, `permissions.allow`, the default permission mode, `agent`, `skillOverrides`, and `statusLine` stop applying at sign-in. `allowedMcpServers` stops applying as well, unless the computer also sets `allowManagedMcpServersOnly`.